A life sciences organization deciding where to begin with AI can look at three candidates: analyzing clinical trial protocols, synthesizing research and reviewing literature, or generating scientific documentation and regulatory reports. Each is meant as a starting point that builds capability and trust before more complex scientific decision support. All three are recommended as strong first pilot projects in Anthropic's Enterprise AI Transformation Guide for Life Sciences.